**Q: Can I get both adoption numbers and developer satisfaction for Claude Code out of telemetry alone?**

Only the adoption side. In Anthropic's "prove" lever for Claude Code on Google Cloud, the step that maps usage to ROI, adoption and usage metrics are all derived from Claude Code's OpenTelemetry (OTel) data. They include activated users and their weekly and daily usage, which reveal depth of use, retention over time and who your power users are.

Satisfaction is gathered from people. Those metrics cover engineers' happiness with Claude Code, perceived time savings, confidence in the output and any friction they run into. Anthropic describes collecting them through a short survey run before and after rollout, followed by ongoing check-ins with users.